Kwame maintains his company's component guidelines and research notes, all stored in an internal wiki. He is setting up the design plugin from Anthropic's knowledge-work-plugins repository and wants to learn which documentation tools it names, since the company keeps some pages in Notion and older ones in Confluence.

Such tools belong to the knowledge base connector category, which appears in plugin files as the placeholder `~~knowledge base`. The plugin includes the Notion MCP server for it and lists Confluence, Guru and Coda as other options. MCP servers are the connectors between the plugin and outside tools. Notion is thus the pre-configured choice in this category. Confluence, Guru or Coda can take the role too, because the placeholder means whatever knowledge base the user connects and any MCP server in that category works.